**Who picks the amount of reasoning per request, me or Claude? I assumed I'd have to specify it each time.**

Claude picks it. On Claude Platform, the model determines how much thinking (reasoning before the answer) each request needs. The mode that does this is called adaptive thinking, set in the Messages API with `thinking={"type": "adaptive"}`. Send `claude-opus-5-6` a question that needs a single fact and it may think briefly or skip thinking altogether. Send it a tricky bug and it may reason at length before replying. Two requests with the same `thinking` setting can therefore get very different amounts of thinking, without you specifying an amount for either.